Every successful reply in a dog-training coach gets logged as "turn persisted on server," and the developer has postponed the fallback code to a later sprint on the strength of those logs.

The log line claims more than the API says. On a message thread, the beta Messages API feature (header `message-threads-2026-08-12`) that holds a conversation server-side for a short time, neither a create response nor a continue response reports whether the turn was stored. The coach finds out only on its next continue request, which either works or returns a 404 with the code `thread_not_found`.

The application therefore remains the source of truth. It should save each owner message and each Claude reply itself, and ship the replay path in the first version: a new `"thread": {"type": "create"}` request carrying the full conversation, `system` and `tools`.